Dispatchers at a freight brokerage get a checklist in their quoting tool, where they tick which instruction packages Claude should have for a job: rate sheets, customs paperwork, carrier letters. The developer needs to know where those picks go in the call and how many boxes can be ticked at once.

Those packages are Agent Skills, folders of instructions, scripts, and resources that extend Claude. In a Messages API request they belong in the `container` parameter, inside an array named `skills`. One request can carry up to 20 of them, so the checklist should stop at 20. With the Python SDK, two picks look like this:

```python
client = anthropic.Anthropic()

response = client.messages.create(
    model="claude-opus-5-6",
    max_tokens=4096,
    container={
        "skills": [
            {"type": "anthropic", "skill_id": "xlsx"},
            {"type": "anthropic", "skill_id": "docx"},
        ]
    },
    messages=[{"role": "user", "content": "Draft a rate sheet and a cover letter"}],
    tools=[{"type": "code_execution_20250825", "name": "code_execution"}],
)
```

The code execution tool in `tools` is required whenever Skills are attached.